**If a streaming event type that my `switch` statement has never handled arrives from the Claude API while my `anthropic-version` header is unchanged, is that a bug on Anthropic's side?**

No, that is allowed. A Claude API version preserves the input and output parameters that already exist, but Anthropic may still make four kinds of change without issuing a new version:

- adding new optional inputs
- adding more values to the output
- changing the conditions under which specific error types occur
- adding new variants to enum-like output values (fields with a fixed-looking set of possible values)

Streaming event types are an example of that last kind, so a new one can appear under the version you already send. Give the `switch` a default branch that tolerates unknown types, and expect the conditions that trigger a given error type to be able to change too.